`session.error` carries the news that session creation leaves out. In Claude Managed Agents (beta), creating a session validates neither connectivity to Model Context Protocol (MCP) servers nor the credentials in the session's vaults, the registered collections of credentials it references. An unreachable server or a rejected credential is reported through this event on the started session. The event identifies the affected server in `mcp_server_name` (Java, PHP: `mcpServerName`; C#: `McpServerName`; Go: `MCPServerName`) and includes a `retry_status` (Java, PHP: `retryStatus`; C#, Go: `RetryStatus`).